**Q: When did memory for Claude Managed Agents show up in the Python SDK, and is there a beta header connected with agent memory?**

The Anthropic Python SDK added the public beta of Claude Managed Agents (CMA) Memory in version 0.97.0, released on 2026-04-23. A beta header for agent memory, `agent-memory-2026-07-22`, followed in version 0.116.0, released on 2026-07-02. The dates can look like a typo, but both are correct: the header's name ends in 2026-07-22, while the SDK release that added it was dated 2026-07-02. Spell the header with the 07-22 date.